Tomasz, a platform engineer at a game studio, pushed a Claude Code managed settings file to every workstation with the company's LLM gateway address and a command that fetches each person's key. The file is sitting on disk, yet some machines behave as though the gateway address and the key command were never set.

A second settings source is the first thing to check. When an organization uses server-managed settings for Claude Code as well, those settings can take precedence over the managed settings file. The file's `apiKeyHelper` (the command that fetches the gateway key) and its `ANTHROPIC_BASE_URL` (the gateway address) can then stop applying.

Tomasz asks whether the studio has server-managed settings in use. On an affected machine, he opens the **Status** tab of `/status` and looks for a base URL line, such as `Anthropic base URL`, showing the gateway address.